**How did Ramp's CTO first try out Fable? I'd be nervous running a pile of model-written code I hadn't read.**

He picked a case where data could judge the code. On Office Hours with Boris Cherny, Ramp CTO Rahul Sengottuvelu said one of the first things he did with the Fable model was look for a use case at Ramp that could be empirically verified. It had to be a large piece of Fable-written code that he hadn't read, and it had to live in a non-product place, which for Ramp meant CI, in the testing suite. He also wanted to produce a lot of data and check whether the code acted as it should. At the time of the interview, he said it had been running in shadow for a few weeks and was consistently faster than Ramp's existing implementation.